To work through one organization's complete checklist from the Claude for Government tenant admin portal, a tenant administrator can load it inline. Its steps match those on the organization Readiness page, and its buttons affect that organization even when a different one is being viewed in the organization admin portal. The way in is to expand the organization's row on the tenant **Readiness** page.